**Q: Zoom RTMS is rejecting my handshake signature. I suspect it's because I encoded it as base64 and it wants hex. Am I right?**

Yes, the signature must use hex output, not base64. That is one of four items on the invalid-signature checklist in the RTMS troubleshooting guide of the partner-built Zoom Plugin for Claude. If switching to hex doesn't clear the error, work through the other three:

- Use the correct `clientId`, not the app name.
- Use the correct `clientSecret`, which keys the HMAC.
- Leave no extra spaces in the message, which has the form `clientId,meetingUuid,streamId`.

The encoding is set in the last call here:

```javascript
const signature = crypto.createHmac('sha256', clientSecret)
  .update(message)
  .digest('hex');
```